`SUCCESS`, `FAIL` and `MEETING_NOT_INIT` are the three general codes of the Zoom Meeting SDK for Web, as listed in the error-code reference of the Zoom plugin for Claude. `SUCCESS` is code `0` and means the function was invoked successfully. `FAIL` is code `1`, a general function error, and the advice is to check parameters and SDK state. `MEETING_NOT_INIT` is code `2`; it says the meeting is not initialized, and the fix is to call `init()` before `join()`.